`package-reader` is one of three isolation tiers in the Valuation Reviewer managed-agent template in Anthropic's anthropics/financial-services repository. It is the tier that touches the untrusted valuation packages supplied by GPs (general partners). Its tools are limited to `Read` and `Grep`, and it has no connectors. What it returns is JSON that is length-capped and schema-validated.